**Comparison: streaming or batching Claude code execution work**

The code execution tool, which lets Claude run Bash commands and edit files in a sandboxed container, works with streaming on the Claude Messages API and can also be included in the Messages Batches API. Price does not separate batch from regular use of the tool: code execution calls in a batch cost the same as those in regular Messages API requests.

Streaming, enabled with `"stream": true`, delivers code execution events as they occur. A Bash call looks like this on the wire:

```sse
event: content_block_start
data: {"type": "content_block_start", "index": 1, "content_block": {"type": "server_tool_use", "id": "srvtoolu_xyz789", "name": "bash_code_execution"}}

event: content_block_delta
data: {"type": "content_block_delta", "index": 1, "delta": {"type": "input_json_delta", "partial_json": "{\"command\": \"python analyze.py\"}"}}

event: content_block_start
data: {"type": "content_block_start", "index": 2, "content_block": {"type": "bash_code_execution_tool_result", "tool_use_id": "srvtoolu_xyz789", "content": {"type": "bash_code_execution_result", "stdout": "   A  B  C\n0  1  2  3\n1  4  5  6", "stderr": "", "return_code": 0, "content": []}}}
```

The block at index 1 announces the call, and its deltas carry the input as `partial_json`. Between the last delta and the block at index 2 there is a pause while `python analyze.py` runs. The result then lands at index 2, tied to the call by `tool_use_id`, with `stdout`, `stderr`, `return_code` and `content` already filled in.

The asymmetry sets a limit on what streaming offers. A client can watch the command take shape through `input_json_delta` events, but it receives the output only as one complete block in a single `content_block_start` event. A parser needs a buffer for input and none for results.